**Q: Fixtures and dies: how does quote-build in Claude for Manufacturing handle them?**

A: They go on the tooling line of the skill's cost buildup. Tooling is often charged separately as NRE, non-recurring engineering, rather than amortized. The quote-build skill warns that whether tooling is amortized or charged separately "changes the comparison entirely", so it requires two things to be stated. The first is which treatment applies, amortized or charged separately. The second is who owns the tooling at the end. Tooling is one of the seven lines that Anthropic's plugin uses to build a quote's cost.